**Resumable Messages: models on the Claude API, Google Cloud and Microsoft Foundry (hosted on Anthropic)**

Resumable Messages, which continue a paused assistant turn with a resumption token, are in beta on the Messages API. One model list applies to the Claude API, Claude Models on Google Cloud (Anthropic managed), Claude Models on Google Cloud (Google managed) and Microsoft Foundry (hosted on Anthropic):

- Claude Fable 5.2, 5.1 and 5
- Claude Mythos 5.2, 5.1 and 5
- Claude Opus 5.6, 5.5, 5 and 4.8
- Claude Sonnet 5.6, 5.5 and 5
- Claude Haiku 5.5